**Q: Someone plugs in a headset halfway through a session and my microphone picker doesn't show it. How do I catch that in the Zoom Video SDK for Web?**

Register a listener for `device-change`, which the SDK fires when a device is plugged in or removed. The example handler in the Zoom plugin for Claude takes no payload. It asks the `stream` object for fresh device lists instead, calling `stream.getCameraList()`, `stream.getMicList()` and `stream.getSpeakerList()`, and passes each result to the app function that redraws the matching list:

```javascript
client.on('device-change', () => {
  console.log('Device list changed');
  // Refresh device lists
  updateCameraList(stream.getCameraList());
  updateMicList(stream.getMicList());
  updateSpeakerList(stream.getSpeakerList());
});
```